In a Code session running on the device, Claude can reach beyond the session's folders for a file to send to a managed MCP server, starting with version 19.56994.0 of Claude Desktop on 3P. Every such file brings its own question to the user, unless the session is in bypass permissions mode. An administrator who wants to rule these uploads out altogether sets `blockReadsOutsideWorkingDirectories` to `true`, after which Claude can't send them.